Photos of community event flyers become calendar entries in a neighborhood app built on the Claude API. Before trying a cheaper configuration, the developer starts writing a second Claude call to grade the first one's output.

A model-graded judge is the fallback in a minimal cost eval, acceptable when nothing cheaper exists, and it is API spend that needs approval. Three other methods come first, and the pick is whichever is cheapest for the workload:

- Diff each output against a golden answer.
- Have a person score each output on a short rubric.
- Run an automated checker, such as tests passing, JSON validating or required fields being present.

Calendar entries suit the cheap options. A script can confirm that the JSON validates and that date, time and venue are present, and the developer can diff those values against correct answers written once for the 20-30 frozen flyers.